**List Skills on Microsoft Foundry**

On Microsoft Foundry, the Claude API's beta List Skills endpoint (`GET /v1/skills`) is reached under the `/anthropic` prefix of a host built from the Foundry resource, `$ANTHROPIC_FOUNDRY_RESOURCE.services.ai.azure.com`. The request authenticates with a header named `api-key`, whose value comes from the `ANTHROPIC_FOUNDRY_API_KEY` environment variable. It also sends `anthropic-version: 2026-10-21`.

```bash
curl https://$ANTHROPIC_FOUNDRY_RESOURCE.services.ai.azure.com/anthropic/v1/skills \
    -H 'anthropic-version: 2026-10-21' \
    -H "api-key: $ANTHROPIC_FOUNDRY_API_KEY"
```